**Private suggestions in Claude Tag**

A private suggestion is a card that Claude Tag, Claude working inside Slack, posts in a channel thread. Only one person in the channel can see it. The card carries the label "From Claude, only you can see this" and states what Claude offers to do for that person. It has two buttons, **Yes, do it** and **No thanks**. A private suggestion is one of two ways Claude may offer help in a thread; the other is a one-line reply that everyone can see.